**Last I heard, `/design` doesn't work in Code sessions in Claude Desktop on 3P. Still true?**

That holds only before version 20.3155.0, where Claude's design and deck tools aren't available in any Code session. In Claude Desktop on third-party (3P) 20.3155.0 or later, `/design` and `/slides` work in a Code session that runs on your computer, and the design or deck opens beside the session. Your administrator must have turned on Design and Slides.

Some Code sessions are still excluded. The tools aren't available in sessions that run over SSH, sessions that run in WSL, or sessions that start through a launcher.